**A TCP setting that belongs with the runner's firewall**

A network engineer at a regional retailer, Hannah, is reviewing a VM that will host a Claude Code self-hosted runner. The packet filter is written, and she wants to know which TCP option must change alongside it. For runners that run directly on Linux VMs behind the self-hosted Agent Proxy (public beta), the runner egress rule, which allows the runner's user to reach only the proxy, comes with turning off Multipath TCP.

She sets `net.mptcp.enabled` to `0` in a sysctl file on the VM:

```bash
echo 'net.mptcp.enabled = 0' | sudo tee /etc/sysctl.d/99-claude-runner-egress.conf
```

The setting goes in the VM image, or the VM is rebooted before the runner starts. The egress check script checks that it is in place.